**"Open example.com/docs and tell me how to get started": the round trips**

That prompt, sent to `claude-opus-5-6` with a `browser_toolset_20260801` entry in `tools` (other tools may join it), first produces requests for browser operations rather than an answer. The response stops with `stop_reason: "tool_use"` and might ask for `navigate` and `read_page`. Your application performs them in a browser it operates and reports what happened. The exchange repeats until a text response for the user comes back. This cycle, hosted by your application, is the browser use tool's agent loop on the Claude API.